Name-to-URL pairs are what the proxy in a Claude Platform MCP tunnel (research preview) needs in order to load its upstream destinations. Given a YAML list of them, it stops with `cannot unmarshal !!seq into map[string]string`. The cure is to rewrite the block as a map under the `routes` key, with one `name: URL` entry for each server:

```yaml
routes:
  mcp: http://your-mcp-server:8080
```